A developer at a machine shop is wiring up a skill that hands stoppage records to the daily report, and she notices the plant's fault codes are a mess of local abbreviations. Her instinct is to translate them into one tidy list on the way through. The downtime record contract (version 3) in the claude-for-manufacturing plugin, part of Anthropic's claude-plugins-official repository, forbids that. Its `reason_code` field carries the plant's own code verbatim. The emitting skill, `breakdown-diagnosis`, must not remap it to a canonical vocabulary when it passes the record to the consuming skill, `daily-production-report`. A code arrives exactly as the plant wrote it:

```yaml
reason_code: MECH-04
```

Inconsistent codes are something `daily-production-report` is meant to report, so cleaning them up beforehand would hide them.